**I use the `ant` CLI daily and know that `--limit` is just page size. So why did `ant beta:organization:users list --limit 10` stop at ten members?**

Your rule holds for most `ant` list commands, where `--limit` sets the page size and `--max-items` caps the results. Five lists in the Admin API, Claude Platform's organization-management API, behave differently: members, invites, workspaces, workspace members and API keys. On these, `--limit` caps the number of results.

```bash
ant beta:organization:users list --limit 10
```

That command prints at most ten members. The same meaning applies to `:invites list`, `:workspaces list`, `:workspaces:members list` and `:api-keys list` under `ant beta:organization`. It also differs from the Python SDK, where `limit=10` on the member list is a page size and the iterator keeps fetching.